The **Scheduled tasks** tab on a Slack channel's Claude Tag Configure page lists that channel's routines. For each routine it shows three details: the schedule, the status, and the last run. The Configure page is a claude.ai page for one channel, opened from the **Configure** link in the footer of any Claude reply there. Routines themselves are changed by talking to Claude in the channel.